# Decision guide: Claude API options that change a feature's retention rating

In the Claude Messages API (`/v1/messages`), an option can have a narrower rating than the feature it belongs to. The ratings concern zero data retention (ZDR, both Legacy ZDR and the beta EFS ZDR, whose ratings cover `api.anthropic.com` only) and HIPAA readiness.

| Feature or option | ZDR | HIPAA |
| :-- | :-- | :-- |
| Prompt caching | Yes | Yes |
| Cache diagnostics (`diagnostics`) | Yes (qualified) | No |
| Thinking (`thinking`), adaptive thinking | Yes | Yes |
| Thinking titles (`display: "titles"`) | Yes | No |
| Web search (`web_search`) | Yes | Yes |
| Web search dynamic filtering | No | No |

**Adding diagnostics to prompt caching.** Caching alone stores no prompts or outputs. It holds KV cache representations and cryptographic hashes in memory for the cache's time to live (TTL), then promptly deletes them. Diagnostics briefly retains a fingerprint of hashes and token-count estimates to compare with the next request. "Yes (qualified)" marks such a bounded artifact. Under HIPAA readiness, caching is eligible and diagnostics is not.

**Adding titles to thinking.** ZDR eligibility is unchanged. For a HIPAA-enabled organization, sending the `thinking-display-titles-2026-12-01` beta header produces a 400 error, so such an organization leaves the header out.

**Moving to a newer web search version.** From `web_search_20260209` onward, the tool uses dynamic filtering, which depends on code execution. By default these versions fall outside Legacy ZDR, EFS ZDR and HIPAA readiness. Setting `"allowed_callers": ["direct"]` on the tool disables the filtering.

Under Legacy ZDR, "Yes" applies to a Covered Model (one that otherwise requires 30-day retention) only when the organization qualifies to use it that way.